**`abovePrompt:toggle` and `abovePrompt:focus`**

Both of these Claude Code actions apply in the `Chat` keybinding context and work on the band above the prompt, the strip where mods draw their controls. `abovePrompt:toggle`, bound to Ctrl+X Ctrl+A by default, collapses the band to a one-row hint or expands it again. `abovePrompt:focus`, bound to Ctrl+X Tab by default, moves keyboard focus into the band, then to each open pane, and from the last pane back to the prompt.